# How to give a Python Claude Agent SDK agent persistent memory with CLAUDE.md

A `CLAUDE.md` file holds persistent memory and instructions for an agent. When it is present in the project directory, Claude Code automatically reads it and incorporates its context as the agent is initialized. These steps follow the Claude Cookbook tutorial "The chief of staff agent" (September 12, 2025).

**1. Collect what you keep repeating.** Project context, team preferences and standards are the candidates. Defining them once in `CLAUDE.md`, rather than restating them in every interaction, keeps the agent's behavior consistent and reduces token usage because redundant explanations disappear.

**2. Save the file in the agent's working directory.** The tutorial stores it at `chief_of_staff_agent/CLAUDE.md`.

**3. Point the agent at that directory.** Set `cwd` in `ClaudeAgentOptions` to the folder that contains the file, and pass `setting_sources=["project"]` alongside it.

**4. Open the client, send a query and read the response.**

```python
from claude_agent_sdk import ClaudeAgentOptions, ClaudeSDKClient

MODEL = "claude-opus-5-5"

messages = []
async with ClaudeSDKClient(
    options=ClaudeAgentOptions(
        model=MODEL,
        cwd="chief_of_staff_agent",  # folder containing CLAUDE.md
        setting_sources=["project"],
    )
) as agent:
    await agent.query("What's our current runway?")
    async for msg in agent.receive_response():
        messages.append(msg)
```

`ClaudeSDKClient` is used as an async context manager. The prompt goes out through `agent.query(...)`, and `agent.receive_response()` returns the messages one at a time for the loop to handle.

The question itself carries no company background. The tutorial's `CLAUDE.md` supplies figures of roughly $500K burn and 20 months of runway. One caution applies: the file is guidance, not a hard limit, so the agent, running here on `claude-opus-5-5`, may still consult more detailed data files such as CSVs unless the prompt says otherwise.